The `role` field on a Claude Enterprise member, as returned by the Admin API, holds that person's one organization role. It takes five values:

| Value | Who holds it |
| --- | --- |
| `user` | A standard member |
| `managed` | A member whose permissions come from the custom roles attached to their groups |
| `owner` | An organization owner |
| `membership_admin` | A member able to manage the organization's members |
| `primary_owner` | The primary owner, of whom there is exactly one |

No member holds more than one of these.